Five conditions limit a permission that costs nothing and covers eight activities: using, studying, copying, merging, embedding, modifying, redistributing and selling font files, whether the copies are changed or unchanged. Anyone obtaining a copy of the licensed files, called the Font Software, receives this permission. It is the grant written in the SIL Open Font License Version 1.1, the font license found in the third-party notices of Anthropic's anthropics/skills repository.